**A colleague mentioned a live view for watching a modernization as it progresses. What is that, and is it a finished feature?**

Your colleague probably means the live progress pane, which came with version 1.0.0 of the code-modernization plugin for Claude Code. That release marked it as early access, and it runs in the terminal. The pane shows four things at a glance: the estate map, the rule review deck, the sign-off dialog and the proof. Since the 1.0.0 changelog labels it early access, treat it as an early-stage feature of that release.